An SAP consultant preparing a client workshop expects two kinds of questions. Some attendees will ask how to use SAP's theming tool on BTP and what its concepts mean. Others will ask about the design language behind Fiori screens. He wonders whether he needs a separate add-on for his coding agent for each topic.

One plugin covers both. UI Theme Designer, a plugin for coding agents in the Claude plugin marketplace, bundles two skills. The first gives how-to and conceptual answers about UI theme designer on BTP, which fits the attendees asking about steps and concepts in the tool. The second answers questions about the SAP Design System and SAP Fiori design tokens, which fits the attendees asking about the design language. Because the two skills come bundled in a single plugin, the consultant installs UI Theme Designer once from claude.com/marketplace/plugins/ui-theme-designer and gets both.